**Local processing with no telemetry, according to Bentley**

All processing stays on the user's own machine, no data goes to the cloud, and there is no telemetry: these are the three privacy statements that Bentley Systems makes about its STAAD.Pro plugin in the Claude marketplace. Bentley sums them up with the label "Privacy-first", one of the key features in its listing for the OpenSTAAD MCP Server.